**Structured JSON as a worker's final output**

A parallel worker that finishes normally hands back JSON containing a `summary` and a list of `findings`. In Anthropic's Python orchestration mode example for the Claude API, that JSON is the input of a tool call, serialized with `json.dumps(block.input, indent=2)`, and no further request follows it. A worker that uses up its `MAX_SUBAGENT_TURNS` iterations without finishing returns the plain string "(subagent hit the turn limit before finishing)" in its place. The custom tool whose call closes the loop is `report_findings`.